**Shortest possible request that lets Claude see and control a screen?**

Send a Messages API request with one toolset entry in `tools` and a prompt that needs desktop work. In the Python SDK:

```python
client = anthropic.Anthropic()

response = client.messages.create(
    model="claude-opus-5-6",
    max_tokens=1024,
    tools=[{"type": "computer_toolset_20260801"}],
    messages=[{"role": "user", "content": "Save a picture of a cat to my desktop."}],
)
```

The single entry `{"type": "computer_toolset_20260801"}` declares the whole computer use toolset, with member tools such as `screenshot` and `left_click`. No beta header goes on this request. Check your model first: Claude Opus 4.7, Claude Opus 4.6, Claude Sonnet 4.6 and Claude Opus 4.5 support computer use only through the earlier `computer_20251124` tool version, which does require a beta header. The toolset isn't currently available in Claude Managed Agents.